A command-line tool in Go that manages Claude Message Batches (groups of Messages API requests handled asynchronously) can submit with `New`, poll with `Get` and read output with `ResultsStreaming`. Two more subcommands are natural: one that calls off a batch given its ID, and one that steps through existing batches. The Claude Go SDK covers both on the same `client.Messages.Batches` service, with `Cancel` for the first job and `ListAutoPaging` for the second.

```go
// "stop" subcommand
_, err := client.Messages.Batches.Cancel(ctx, batchID, anthropic.MessageBatchCancelParams{})

// "ls" subcommand
iter := client.Messages.Batches.ListAutoPaging(ctx, anthropic.MessageBatchListParams{Limit: anthropic.Int(20)})
```